Network, route, restart: that sequence takes a private MCP server of your own from unconnected to reachable through the tunnel built in the Claude Platform quickstart. MCP tunnels are in research preview. The server first joins the stack's Docker network, either as a service in `docker-compose.yaml` or by running on that network separately. Next, `config/mcp-proxy.yaml` gains a route for it. The proxy container is then restarted with `docker compose restart mcp-proxy`.